**Q: How should I lay out my chunks in Python so Claude can tell which ID belongs to which text when re-ranking?**

Wrap each chunk in tags that pair its ID with its content. The example `reranker_fn(docs, query_text, k)` in the Claude Academy course "Claude with Amazon Bedrock", a function that has Claude reorder search results by relevance, does it like this:

```python
joined_docs = "\n".join([
    f"<document><document_id>{doc['id']}</document_id>"
    f"<document_content>{doc['content']}</document_content></document>"
    for doc in docs
])

prompt = f"""You are about to be given a set of documents...
{query_text}
{joined_docs}
"""
```

Each document becomes one `<document>` element holding a `<document_id>` from `doc['id']` and a `<document_content>` from `doc['content']`. The elements are joined with newlines into `joined_docs`, and that string goes into the prompt together with the user's question, `query_text`.